**An example `DiscoverResult`**

`DiscoverResult` is the object a Model Context Protocol (MCP) server returns for `server/discover`. The example below, from MCP specification version 2026-07-28, shows a server that supports one protocol version and declares the `tools` and `resources` capabilities. Its name and version appear inside `_meta`, under the key `io.modelcontextprotocol/serverInfo`.

```json
{
  "resultType": "complete",
  "supportedVersions": ["2026-07-28"],
  "capabilities": {
    "tools": {},
    "resources": {}
  },
  "_meta": {
    "io.modelcontextprotocol/serverInfo": {
      "name": "ExampleServer",
      "version": "1.0.0"
    }
  },
  "instructions": "This server provides weather and resource utilities. Prefer `get_weather` for forecast lookups.",
  "ttlMs": 3600000,
  "cacheScope": "public"
}
```